Every time a construction software firm adopts a new documentation site, its automation creates a fresh rule allowing Claude to read it. The pattern works for a long while, then a request fails with `400` and this message:

```text
the bundle holds as many Bundle Domains as it can
```

In the Claude Tag API, which is in beta for Claude Enterprise organizations only, this is `domain_limit_exceeded`. The Bundle has reached its limit on domain entries, the rules that allow or block hosts.

The firm has two ways forward. It can delete an entry first, such as one for a site that it no longer uses. Or it can add the new host to an existing entry, provided that entry has the action, ports, methods, and paths that the firm wants. The second option suits documentation sites that all need identical treatment, since the entry count doesn't grow.